**Memo: the case for automating part of our support desk with Claude**

To the operations committee: this memo tests our situation against the criteria in Anthropic's customer support agent guide. The proposal is to automate portions of the support process with an LLM (large language model), specifically Claude.

*Workload.* Three indicators concern volume and timing. Our queue contains many near-identical questions, which Claude handles efficiently and which would leave human agents free for more complex issues. We want 24/7 availability, and Claude can answer at all hours without fatigue, whereas continuous human staffing can be costly and challenging. Our peak periods bring sudden jumps in queries, and Claude can take those on without our hiring and training additional staff.

*Quality of answers.* Two more indicators concern what customers receive. Claude can quickly retrieve, process and combine information from vast knowledge bases, where an agent might need time to research or consult multiple sources. Claude can also be instructed to represent our tone and values consistently, while individual agents might differ in communication style.

*Why Claude rather than another LLM.* The guide offers three considerations, and each one matches a priority of ours:

1. We care about natural, nuanced conversation, and Claude's language understanding supports context-aware exchanges that feel more human-like.
2. Customers often send complex, open-ended queries. Claude can cover a wide range of inquiries without scripted responses and without extensive programming of the permutations of what users might say.
3. We need multilingual support that scales. Claude can converse in over 200 languages, with no separate chatbot or extensive translation process for each supported language.